**Blocking, limiting or opening SSH hosts on 3P**

Leaving the key unset doesn't guarantee that SSH remote sessions are off in Claude Desktop on third-party (3P), because an `sshHostAllowlist` in Claude Code managed settings on the device can still allow hosts. An administrator closes that path by delivering `[]`, which turns the feature off and overrides the Claude Code list. A value that isn't an array of strings counts as `[]` too. For selected hosts only, the value is a list such as `["build01.corp.example.com", "*.dev.example.com"]`, and for every host it is `["*"]`. All of these go in Claude Desktop's own `sshHostAllowlist`, and the feature needs 1.40609.0 or later.